Security teams face pressure to discover and repair software vulnerabilities earlier than before, according to Anthropic, because attackers now use AI both to find such flaws and to exploit them. Anthropic says the effect extends to management as well, altering the way a security program chooses its priorities and evaluates its teams. This reasoning is the stated premise of the Anthropic webinar for security leaders called "The State of Cybersecurity: What Frontier AI Changes for Security Leaders."